Can one turn of a Claude API message thread (beta) stream while the next doesn't, or use its own stop sequences? Yes, and no new thread is needed. The same freedom covers the output limit, the request metadata and the service tier, along with any other field that the message threads documentation doesn't name. The thread doesn't require these values to match its create request. In the thread's field grouping, `stream`, `stop_sequences`, `max_tokens`, `metadata` and `service_tier` are called free fields.